**Q: App Attest tokens for the Claude API: lifetime, scope, permissions?**

They expire after 1 hour, they're scoped to your workspace, and they allow exactly two operations: sending messages and counting tokens.

App Attest is the method that lets an iOS or macOS app call the Claude API from the device, and what it identifies is the app. Nothing in the token says who is using it. If your app treats one person differently from another, that per-user logic has to live in your own app code. The short lifetime needs no work from you, because the Claude for Foundation Models Swift package (in beta, requiring the OS 27 betas) requests new tokens as they expire.